**Q: Our rotation flips weekly and the handoff notes are always rushed or missing. Could Claude write them for us?**

Claude Tag can post the on-call handoff as a scheduled routine, meaning a task that it runs at a time you set, for example every Monday. It builds the handoff from the week's alert threads in the on-call channel, so the incoming engineer starts with what happened and what is still open. Ask for it in a message in that channel, and keep a time zone in the message along with the day and time. Anyone in the channel can later change or disable the routine by naming it.